**What goes in Subdomain and Path when adding a tunneled MCP server to a Claude Managed Agents session?**

**Subdomain** takes the subdomain that your proxy's `routes` map sends to the MCP server. The proxy is part of the tunnel stack you run in your network. **Path** takes the path that the MCP server itself expects. With `wiki` as the subdomain and `mcp` as the path, the **Resolves to** line in the Claude Console's **Create session** dialog box shows:

```
https://wiki.abcd1234.tunnel.anthropic.com/mcp
```

Here `abcd1234.tunnel.anthropic.com` stands for the domain assigned to your tunnel. Check that the line shows your subdomain and path under that domain before moving on. MCP tunnels on Claude Platform are a research preview feature.